Starting a dev server from a sandboxed Claude Code command on macOS requires permission to listen on a port. That permission covers any local address, so a listener on a non-loopback address is reachable from other machines. It also opens every localhost port, where a service lacking authentication, a debugger for example, can do work for the command outside the sandbox. The permission is off by default and is enabled by setting the Boolean `sandbox.network.allowLocalBinding` to `true`.